Mei has read plenty of competitor reports that ended without telling her team what to do on Monday. As head of a three-person marketing team at a language school, she wants a short list of next steps. The brief from the competitive-brief skill, part of the marketing plugin in Anthropic's knowledge-work-plugins repository, closes with a section called Recommended Actions.

The skill calls for 3-5 specific, actionable recommendations, each based on the analysis earlier in the brief. It covers two time frames. Quick wins are things that can be acted on this week. Strategic moves are longer-term positioning or content investments. Mei can hand the first kind to her team right away and bring the second to planning discussions.

She installs the plugin and then runs `/competitive-brief`:

```bash
claude plugin marketplace add anthropics/knowledge-work-plugins
claude plugin install marketing@knowledge-work-plugins
```